**Q: I sent `user.interrupt` expecting it to kill everything in my Claude Managed Agents session. Does it end the workflow runs too? Should I target the run's threads instead?**

It ends no run, and targeting the threads won't help. In Claude Managed Agents (beta), a `user.interrupt` with no `session_thread_id`, or one that names the primary thread, stops the agent's turn and leaves any open dynamic workflow runs unended. An interrupt that names one of a run's threads stops nothing at all. More generally, no event your client sends ends a workflow run. If you want the runs gone, send a `user.message` asking the agent to stop them.